Once every intended user of a Claude Code Discord plugin bot is on the allowlist, or when pairing replies would draw spam, the bot can ignore unlisted DM senders without answering them. That is the `allowlist` value. A stricter value, `disabled`, discards all traffic, even from allowlisted users and from guild channels. Both replace the default, `pairing`, which answers unknown senders with a code. The three are values of `dmPolicy`, set by running `/discord:access policy` followed by the chosen value.